Say an agent's prompts tell Claude to keep answers brief and describe when to call a tool. Those are length-control and tool-triggering prompts, two of the four categories that might behave differently after a switch to a newer Claude model. The other two are instruction-following prompts and subagent prompts. Flagging all four is part of what the `claude-api` Agent Skill does when you run `/claude-api migrate`.